**My understanding is that Apollo's person enrichment in Claude always returns a phone number alongside the email, at no extra cost. Correct?**

That is mistaken on both counts. The Apollo.io connector for Claude enriches people, meaning it adds details to their records, with work emails and with phone numbers only where those are available. A phone number is therefore not assured for every person. Cost also differs, because Apollo's listing in the Claude marketplace states: "Revealing phone numbers uses additional credits." Someone enriching a set of prospects through Claude should expect that some people may have no phone number available and that revealing the numbers that do exist will use more credits.